A procurement lead, Farouk, suspects that very long inputs account for much of his company's Claude Enterprise token use. He wants to isolate that usage and see how it divides between quicker and ordinary processing.

The firm's existing integration calls the legacy `GET /v1/organizations/analytics/usage_report` endpoint with a `read:analytics` API key. Its `context_windows[]` filter selects a context-window pricing tier, either `0-200k` or `200k-1M`. `speeds[]` selects the inference mode, `fast` or `standard`. `inference_geos[]` selects the inference region: `global`, `us`, or `not_available`, which matches rows where the region is unset. Each filter has a `group_by[]` counterpart (`context_window`, `speed` and `inference_geo`) that produces a row per value. Farouk filters on tier and groups by mode:

```
GET /v1/organizations/analytics/usage_report?starting_at=2026-05-01T00:00:00Z&context_windows[]=200k-1M&group_by[]=speed
```

New integrations should call `GET /v1/organizations/analytics/usage` instead.